A wedding planning assistant has standing instructions that started as one sentence and now include a tone guide and a venue list. Its developer would like to keep the two parts as separate pieces in C#, and goes searching for a class made specially for system instructions.

No such class exists: the Claude C# SDK does not define `SystemTextBlockParam`. The `System` property on the request has the type `MessageCreateParamsSystem?`, a union that accepts either a `string` or a `List<TextBlockParam>`. Separate pieces are therefore ordinary `TextBlockParam` objects:

```csharp
System = new List<TextBlockParam> {
    new() { Text = toneGuide },
    new() { Text = venueList },
},
```

The list must be a concrete `List<TextBlockParam>`, since an array literal won't convert to the union. For a prompt in one piece, assigning a plain `string` to `System` remains valid.